A wedding-photography studio has a Claude Managed Agents session tidy up album folders after each shoot, perhaps twice a week. The tools run on the studio's own machine in a self-hosted sandbox, an environment where Anthropic runs the agent loop and a worker on your side executes tool calls. Keeping `EnvironmentWorker.run()` looping all week for two jobs feels excessive.

Webhook-driven wake is the alternative to that always-on worker. It has four steps:

1. Register a webhook for `session.status_run_started`.
2. Verify each delivery with `client.beta.webhooks.unwrap()`.
3. Drain the environment's work queue with the poller, `client.beta.environments.work.poller(...)` in Python.
4. Hand every claimed work item to `handle_item()`, which services one already-claimed item without polling.

Start the drain as a background task and acknowledge the delivery without waiting for it, since a session run outlasts the webhook delivery timeout.